**Keeping the transcript apart from the instructions**

A request for interview questions has two ingredients: the material to work from and the directions on what to do with it. The Claude Cookbook notebook that pairs Deepgram with Claude, published April 10, 2024, places them in different parts of an Anthropic Python SDK call. Directions are supplied through the `system` parameter of `client.messages.create`. The transcript, held in `message_text`, goes in whole as one user message, and the one-item list that contains it is named `formatted_messages`.

```python
formatted_messages = [{"role": "user", "content": message_text}]
```